A wrapper library that adds a hash check to every change in a Claude Managed Agents (beta) memory store cannot use one parameter throughout, because each operation on memories (the store's text documents) differs. For an edit, the hash is wrapped in an object, `{"type": "content_sha256", "content_sha256": ...}`, and sent as `precondition`, which UpdateMemory alone accepts. For a removal, DeleteMemory uses the optional `expected_content_sha256`. For a new document, CreateMemory takes no `precondition`; it returns `409` `memory_path_conflict_error` when the `path` is occupied.